**Q: I figured Anthropic-run tools and the functions I host would need separate fields in a Claude request. Where does the advisor go relative to those?**

There is a single `tools` array in the Messages API request, and all three kinds live in it: server-side tools such as web search (`web_search_20250305`), the beta advisor tool (`advisor_20260301`), and your client-side custom tools.

The executor, meaning the model that carries out the task, can draw on any of them within one turn. It can run a web search, consult the higher-intelligence advisor model for a plan, and call one of your functions. The advisor's plan can also shape what the executor reaches for afterward, such as another search or one of your custom tools.